Fast mode access on the Claude API doesn't have to be requested for a model that has a default fast mode rate limit. Fast mode refers to requests sent with `speed: "fast"`. The default has two conditions: only some Claude models have one, and only certain usage tiers qualify for it. A usage tier is the level that defines an organization's limits. On Claude Opus 5, fast mode is in research preview. The feature isn't available on Claude Platform on AWS.